**Telling a finished MCP task from one that still needs input**

A client uses the same method, `tasks/result`, both to learn what a paused task needs and to collect its final output, so it must distinguish the two replies. Finished output includes `content`, `isError` and `_meta` with `"io.modelcontextprotocol/related-task"` holding the `taskId`. A paused task returns `inputRequests`. The field that labels them is `resultType`: `"complete"` or `"input_required"`. This shape belongs to the persistent (Tasks) workflow of Model Context Protocol SEP-2322, Multi Round-Trip Requests (Final, created 2026-02-03), whose text does not track later protocol changes.

The `result` of a task that is waiting for input:

```json
{
  "resultType": "input_required",
  "inputRequests": {
    "echo_input": {
      "method": "elicitation/create",
      "params": {
        "mode": "form",
        "message": "Please provide the input string to echo back",
        "requestedSchema": {
          "type": "object",
          "properties": {
            "input": { "type": "string" }
          },
          "required": ["input"]
        }
      }
    }
  }
}
```